**Q: Can't find the Deployment ID. I checked the Developer Keys page in Canvas and it's only the Client ID I got from there.**

The Deployment ID is on a different page. In Canvas LMS, follow this path:

Admin -> Settings -> Apps -> View App Configurations -> Claude LTI Settings Button -> Deployment ID

Since it sits under the Claude LTI entry in App Configurations, install the Claude LTI as an app first. Then enter the Deployment ID, along with the Canvas Domain and the Client ID from Admin -> Developer Keys, in the modal that opens when you enable Canvas under Organization settings > Connectors in Claude for Education. Click "Save Changes" to finish.